**`CMA_PG_USER` is required**

`CMA_PG_USER` sets the name of the PostgreSQL database's role in the Docker Compose stack of self-hosted Claude Managed Agents. It is mandatory: leave it out of `.env`, the secrets file beside `docker-compose.yml`, and the stack doesn't start. Unlike the database password next to it, the value is a fixed name and not an `openssl` result. The single-machine setup uses `cma_server`:

```bash
CMA_PG_USER=cma_server
```